Retrieval and generation happen in a single function call at the end of the Claude and MongoDB RAG tutorial in the Claude Cookbook (March 6, 2024). The developer does not search the database and prompt the model separately. After writing the question as a Python string named `query`, the notebook hands it, together with the MongoDB `collection` holding the embedded news articles, to one helper. That helper looks up matching articles, asks `claude-opus-5-5` to answer with them as context, and gives back the outcome. Its name is `handle_user_query`, and the final step invokes it like this:

```python
response, source_information = handle_user_query(query, collection)
```